**How does the value-creation-plan skill break down margin improvement?**

It lists five margin expansion levers. In Anthropic's anthropics/financial-services repository, the private-equity plugin's `value-creation-plan` skill starts with pricing optimization, which covers price increases, mix shift and bundling. The second is COGS (cost of goods sold) reduction through procurement savings, supplier consolidation and automation. Third comes OpEx (operating expense) optimization, meaning overhead reduction, shared services and offshoring. Technology investment is the fourth, covering automation, systems integration and data analytics. The fifth is scale leverage, described as fixed cost leverage as revenue grows. Automation appears twice, under both COGS reduction and technology investment.